Two authorization servers can't share an audience in Claude Tag, and the repair depends on which one has the wrong value. When the already connected server claimed the identifier by mistake, it has to be removed and reconnected under its own issuer URL in place of the old audience. Otherwise the new server simply needs the issuer identifier it publishes. In both cases the value goes into **Issuer URL** in the **Connect an authorization server** dialog on the **Federated agent access** page.